Owen curates a collection of older local servers for his team's research assistant. Sending the same opening message to each, he records different results: one answers `-32601`, another `-32602`, and a third says nothing. He suspects that his client is malformed.

The spread is expected. Legacy Model Context Protocol (MCP) servers are those that require an `initialize` handshake, and a request they do not know, such as the `server/discover` probe from the stdio transport of specification 2026-07-28, can arrive before that handshake. Their reaction is implementation-defined. JSON-RPC errors `-32601` and `-32602` are the common replies, but other errors are possible and some servers do not respond at all. Owen's client, which supports both modern and legacy versions, should read all three results as legacy and fall back to `initialize`. It MUST NOT tie that fallback to one specific error code.